**Q: We have Claude Code on Claude Enterprise with zero data retention and a BAA. How do we get to Covered Models like Claude Fable 5?**

The route depends on whether the work must stay under the Business Associate Agreement (BAA). Outside it, you can ask your Anthropic account team to change the retention setting or set up a separate sandbox organization, or you can access Claude Code through a first-party (1P) API organization with standard retention. None of those is covered, so don't submit protected health information (PHI) through them.

To stay under the BAA, replace zero data retention (ZDR) with the HIPAA configuration applied to Claude Code (local mode) and Cowork (local mode) on a HIPAA-ready Enterprise plan.